**Effort in the Messages API: always on**

Effort is always on in the Claude Messages API for models that support it. A request selects its level through `output_config.effort`, and when no value is given, the default level of the model takes over. The Python example asks Claude Opus 5.6 for `medium`:

```python
import anthropic

client = anthropic.Anthropic()

response = client.messages.create(
    model="claude-opus-5-6",
    max_tokens=4096,
    messages=[{"role": "user", "content": "Explain the trade-offs of database sharding"}],
    output_config={"effort": "medium"},
)
```